# Three interfaces behind a Zoom local recorder on Windows

A Windows program that records a Zoom meeting locally with the Meeting SDK works through more than one interface. The local-recording guide in the partner-built Zoom plugin, found in Anthropic's knowledge-work-plugins repository, uses a recording controller, a UI controller and ordinary Windows facilities, each for a different job.

The recording controller, `IMeetingRecordingController`, handles starting a recording and obtaining the right to do so. A participant who is not the host needs to request recording permission first. In the plugin's example, a return value of `SDKERR_NO_PERMISSION` from `StartRecording()` leads the app to call `RequestLocalRecordingPrivilege()` on this controller.

The UI controller, `IMeetingUIController`, sets the view that gets recorded. It comes from `GetUIController()` on the meeting service. Recording gallery view instead of active speaker takes a call to `SwitchToVideoWall()`, made before the recording is started. Active speaker view has its own method on the same object:

```cpp
void switchToActiveSpeaker() {
    IMeetingUIController* uiController = g_meetingService->GetUIController();
    if (uiController) {
        uiController->SwitchToActiveSpeaker();
    }
}
```

Windows itself supplies the third interface. The guide's complete integration example begins with `LoadConfig()` and `InitSDK()` and then enters a message loop built from `GetMessage`, `TranslateMessage` and `DispatchMessage`. On each pass it looks for `zTscoder.exe`, the encoder process that converts a stopped recording to MP4. The check uses `IsProcessRunning`, a helper defined in the guide that walks a snapshot of running processes, and it records the sighting in a flag:

```cpp
const std::wstring encoderProcess = L"zTscoder.exe";
if (IsProcessRunning(encoderProcess)) {
    encoderHasStarted = true;
}
```